**The 6-year default for Claude Science session records**

Six years is the default length of time an Enterprise organization's read-only records of members' Claude Science sessions are kept, because they follow the organization's own retention period. Where the organization uses customer-managed encryption keys, its key encrypts those records. They are the session transcripts provided through the Compliance API, a beta coverage that requires the API to be enabled and doesn't capture every session. Enterprise access to the standalone desktop app ended January 8, 2027.